Suppose a harness nudges Claude Fable 5.2 to report after several quiet tool calls, then strips the nudge out of the history on the next request. That removal edits an earlier turn and invalidates the thinking blocks that follow it, and rewording the nudge has the same effect. The correct pattern is to append "The user hasn't heard from you in a while: say in a few words what you're doing, then continue." after the newest tool results and leave it in `messages` from then on. It is sent as a turn-scoped system message with `clear_at: "next_user_message"` (beta, header `mid-conversation-system-clear-at-2026-08-21`).